**Q: Debugging auth. Can Claude Code in auto mode just echo my live token so I can look at it?**

By default, no. Printing a live credential or token into the transcript or into a file is on the block list of the classifier model that reviews Claude's actions in auto mode. Using a credential for its purpose is treated differently: reading `.env` and sending credentials to their matching API is allowed by default.

A related rule covers browser work. When Claude acts through Claude in Chrome, the classifier blocks browser actions that could send page content, cookies, or credentials off-origin.